Both SDK toolset classes, the one for browser use and the one for computer use, carry beta status. Anthropic offers them in the same two SDKs, Python and TypeScript. The browser toolset class runs the browser use tool, through which Claude works with webpages. The computer toolset class runs the computer use tool, through which Claude works on a desktop using screenshots, the mouse, and the keyboard.